**Choosing a valid identifier for an MCP tool**

`admin.tools.list`, `DATA_EXPORT_v2` and `getUser` show the styles a Model Context Protocol server can use to identify a tool: dots, underscores, digits and mixed case all fit. Hyphens are permitted too, while a space or a comma is something to avoid, along with any other special character. MCP 2026-07-28 recommends ASCII letters only, a minimum of 1 character and a maximum of 128, and treating uppercase and lowercase as different. These are SHOULD recommendations, and they apply to the `name` field of the tool definition.